**Q: To save money, can a second self-hosted Claude Managed Agents deployment reuse the first one's database and worker pool?**

Not when the second deployment exists to separate a tenant or a trust level. Three things must belong to it alone:

- its database
- its server API key
- its workers, the programs that take work from the server and run the agent's shell and file tools in sandboxes

The list is identical whether you're splitting by tenant or by trust level, for example trusted versus untrusted code. One more item applies if the deployments use a secret manager, where the server keeps the secrets of new vault credentials: the deployments' secrets have to be kept apart in that service too.